Automated workflows need a model that follows instructions precisely, and one meeting intelligence team said Claude gave them that precision. The company's founders described Claude's instruction following as superior and pointed to its large context windows (the amount of text a model can work with at a time). For the product's core functionality, the team considered those context windows and Claude's consistent performance an ideal fit. The company, which ran Claude Haiku 3.5 and Sonnet 4 at the time of Anthropic's case study, is Circleback.